On Monday a freelance translator told Claude in detail how she likes client glossaries laid out. On Thursday she opened a new conversation and wondered whether she had to type it all again.

What she typed on Monday was a prompt. Anthropic's "Skills explained" guide (March 5, 2026) defines prompts as the instructions a user gives Claude in natural language during a conversation, and calls them ephemeral, conversational and reactive: the user supplies context and direction in the moment. They are the primary way of interacting with Claude, but the guide says they don't persist across conversations. For repeated workflows or specialized knowledge, Anthropic suggests capturing prompts as Skills, which are folders of instructions Claude loads when relevant, or as project instructions, which apply to all conversations within a Claude Project. Her glossary layout could go into either.